An engineer at a car-wash membership app company wants a clean slate on one item of the organization's security review. She plans to wipe a colleague's sign-off, enter it again under her own name, and keep the explanation he wrote.

On the claude.ai Security posture page (headed **Security Center**), that sign-off is an attestation and wiping it is called clearing. Clearing an attestation deletes its comment, and the deletion cannot be undone. It makes no difference who performs the clear: an Owner loses the comment just as anyone else does.

Clearing is open to members with **Can manage** in a custom role's **Security posture** row, to an **Owner** or **Primary owner**, and to members whose custom role has **Owner access**. If the engineer is one of them, she should copy the colleague's text somewhere else first. Comment loss is also not the only cost of a clear.